Plotting a chart with Matplotlib, crunching arrays with NumPy or pandas, or opening files with openpyxl, python-docx, python-pptx or pypdf needs no installation, provided the agent picks the right interpreter. In a cloud sandbox of Claude Managed Agents (beta), Python 3.10, 3.12 and 3.13 each run under their own command, such as `python3.12`, and none of them has these packages pre-installed. The interpreter that does have them is the default, version 3.11, invoked as:

```bash
python3
```